**Forking sessions, budgeting tokens and prompt files (Python Agent SDK 0.1.51)**

Managing a token budget in the Claude Agent SDK for Python gained a dedicated option in version 0.1.51, named `task_budget`. Access to the CLI flag `--system-prompt-file` came in that release too, through `SystemPromptFile`. On the session side, listings could be paged by offset from 0.1.51 onward, and developers who needed to fork a session or delete one received the functions `fork_session()` and `delete_session()`.